**Q: Why might the ip-legal `oss-review` skill rate LGPL as Critical for one product and Low for another? It's the same license.**

The skill, in Anthropic's claude-for-legal repository, makes the severity rating depend on how the library is linked. Static-linked LGPL in a proprietary product, where the works are combined into one binary, is rated Critical. Dynamic-linked LGPL, where the works stay separable at runtime, is rated Low. The skill summarizes this as "Same license, opposite rating."

For that reason, naming the license family is not enough. The skill warns that writing "LGPL — weak copyleft, linking rules vary" without doing the linking analysis is the answer that gets an engineer sued, so Claude is told to ask or determine how the dependency is consumed.